A trader looking at a year of share prices wants to see on the chart when the company reported results, so she can line those days up with the price moves.

The `earnings-preview-single` skill in the S&P Global plugin (anthropics/financial-services) gathers those dates in Phase 5 to annotate the report's stock chart. Claude calls `get_earnings_from_identifiers` and collects the past earnings dates that fall within the 12-month price window. It writes them immediately to `/tmp/earnings-preview/earnings-dates.csv`, which has the columns ticker, earnings_date, call_name and source:

```
ticker,earnings_date,call_name,source
D,2025-05-02,Q1 2025 Earnings Call,get_earnings_from_identifiers(identifier='D')
D,2025-08-01,Q2 2025 Earnings Call,get_earnings_from_identifiers(identifier='D')
D,2025-10-31,Q3 2025 Earnings Call,get_earnings_from_identifiers(identifier='D')
```

Each row pairs a date with the name of the earnings call and the function call that returned it.